**Stopping an eval case from closing its own markdown block**

An input for a Claude app eval may itself include a line of backticks, such as a ticket with pasted code. In a markdown review file, that line can end the surrounding block early. To prevent it, find the longest backtick run in the case and wrap the case in a longer one. Below, five backticks enclose text whose longest run is four. This enclosing run is called the fence.

``````markdown
`````
Log attached:
````
timeout
````
`````
``````